**`reachability.txt` in the diagnostic report**

`reachability.txt` is a file inside the `.zip` diagnostic report of Claude Desktop on third-party (3P), generated on the device through **Help → Troubleshooting → Generate Diagnostic Report**. Its line for `downloads.claude.ai` shows whether the app reaches that host. A leading `✗` means that the app's request failed, and a leading `✓` means that the app received some answer. The `✓` has a limit: a proxy may have supplied the answer, so the mark is no proof that files arrive complete.